What to call it, which hosts it is for, and the secret itself: a new Claude Tag Bundle credential needs those three things. With the Python SDK and the Claude Tag API (beta, Claude Enterprise organizations only), read the secret from an environment variable such as `BILLING_API_KEY` and pass all three after the Bundle's `capp_` ID.

```python
secret = os.environ["BILLING_API_KEY"]

client.beta.organization.claude_tag.bundles.credentials.create(
    "capp_011CZkZjLP1cWxj5EtMmdgbq",
    display_name="Billing API",
    allowed_hosts=["billing.example.com"],
    auth={
        "type": "bearer",
        "headers": [{"name": "Authorization", "value": f"Bearer {secret}"}],
    },
)
```

The name goes in `display_name`, the hosts in `allowed_hosts`, and the secret in `auth`, which C# and Go write as `Auth`.